An intern at a record label has been asked to help with the label's streaming ads. He has the Spotify Ads API plugin from the Claude marketplace, and he wonders which kinds of request its general reference part is meant for.

That part is a skill named Spotify Ads API Reference. Its description says it should be used when the user asks for things such as:

- "call the Spotify Ads API"
- "create a Spotify ad campaign"
- "manage Spotify ads"
- "pull Spotify ad reports"
- "set up ad sets or ads"
- "upload ad assets"

If his manager wants performance reporting, the intern can ask to "pull Spotify ad reports", which is one of the listed phrases. For new creative files, "upload ad assets" is the matching request.